**Is an agent a throwaway object like a single chat request?**

*Coming from plain Messages calls, I picture a Claude Managed Agents agent as something you build, use once and drop. I'm working in Rust.*

That picture doesn't fit. An agent in Managed Agents (under `client.beta()` in the Rust `anthropic` crate) is a persistent resource: you create it one time, and from then on you refer to it by its ID. Because it lasts, the recommended approach is to define it outside your application logic. Write the agent and its environment as files, keep those files in version control, and sync them to the platform with `ant apply`, a command of the Anthropic CLI. Your Rust program then works with the IDs of resources that already exist.